**`Edit(*)`, `Write(*)`, and `NotebookEdit(*)` allow rules in Claude Code**

An `Edit(*)`, `Write(*)`, or `NotebookEdit(*)` allow rule pre-approves its tool only in the working directories. Pre-approving paths outside them as well requires the bare name of each tool, such as `Edit` or `Read`. Some calls remain unapproved even so, including writes to protected paths and reads from network paths. The `(*)` form shouldn't be relied on as a boundary: versions before v2.1.317 treat it as the bare name, and later versions can too if Anthropic turns the working-directory limit off.